Whether you resubmit yourself or turn to Anthropic support depends on what got in the way of your connector's review. Resubmitting fits when an OAuth app change started an app review and canceled your open request; do it once that review is over. Support fits when a data setting on your Claude Console organization, zero data retention for example, keeps you from submitting connectors in the Console at all. Both remedies apply to sign-up from your connector, a feature of the Signing in with Claude beta.